**Three opt-ins for task-tracking tools: `allowedTools`, `tools`, `env`**

`allowedTools` (TypeScript) or `allowed_tools` (Python), `tools`, and `env` each opt a Claude Agent SDK session in to the task-tracking tools, such as `TaskCreate`. With `allowedTools`, name one of the tools. With `tools`, list the ones you want together with your other built-in tools, because that option restricts built-ins to those it names. With `env`, set `CLAUDE_CODE_ENABLE_TODO_TOOLS=1`. An opt-in is needed on models other than Claude Opus 4.7, Claude Sonnet 4.6, Claude Haiku 4.5 and earlier ones.

```typescript
options: { env: { ...process.env, CLAUDE_CODE_ENABLE_TODO_TOOLS: "1" } }
```